**Q: Where did `delivery_health.last_error` go on `anthropic_beta_telemetry_destination`?**

A: It moved one level down. Version 0.3.0 of the Anthropic Terraform provider (2026-12-16) removed deprecated fields from beta telemetry destinations, as a breaking change. Read `last_error`, `last_error_at` and `last_success_at` under `delivery_health.traces` instead of directly under `delivery_health`.

Since that release, the beta resource no longer sends a beta value by default, and it has the same fields as the generally available API. The API's response to a delete also changed: it has `telemetry_destination_id` instead of `id`.